**Why litigation-legal setup asks for a link before a typed answer**

Making people re-type what they have already written is a failure of an interviewer's first job, according to the setup skill that builds a litigation practice profile in anthropics/claude-for-legal. Material like a handbook, matter portfolio, jurisdiction list, playbook, style guide, escalation matrix or company description probably exists in a document somewhere, so Claude is directed to request a link or pasted text first. When an answer would run past one sentence, the standard prompt is "Paste a link or a doc, or give me the short version." This rule belongs to the litigation-legal plugin's `/cold-start-interview` skill.